Will every feature you use on Anthropic's hosted Claude Managed Agents service be there if you run the service on your own server? Not necessarily, since certain features are limited to the hosted service, and the differences deserve a review ahead of the decision. Much does carry over: the SDK, the `ant` CLI, and the general Managed Agents documentation. That overlap exists because the hosted service and self-hosted Claude Managed Agents expose the same API.